The Zoom plugin for Claude, in Anthropic's knowledge-work-plugins GitHub repository, sets out a security model for apps built on the Zoom Meeting SDK React Native wrapper. Two of its rules concern where tokens and secrets belong. The first reads "Generate tokens server-side only." The second reads "Never ship SDK secret in the app." The tokens that the wrapper uses are the Meeting SDK JWT (`jwtToken`) and the ZAK token (`zoomAccessToken`).